**Q: I'm new to Claude Tag. I fetched one Slack channel and lots of its settings are null. How do I see what's really in effect there?**

By default, Get Slack Channel in Anthropic's beta API puts in `settings` only what the channel itself stores. A null setting there is not set on the channel and is inherited.

```
GET /v1/organizations/claude_tag/slack_channels/{id}
```

To see what applies, send the same request with `include_inherited=true`. The `settings` field then holds what applies in the channel once the settings levels above it are taken into account. That version of the request has its own failure mode: when a settings level could not be read, it fails with 503 rather than resolve against that level.